**breakdown-to-next-report with no CMMS connector**

The breakdown-to-next-report skill in the Claude for Manufacturing plugin still runs end to end when Limble isn't included or no CMMS (computerized maintenance management system) connector is live, which is the default. Step 2, reading the evidence, takes maintenance history from a scheduled export rather than live tickets, and everything downstream is unchanged. The loss is the chain's real-time character. A breakdown is happening now and a nightly export is not, so the tickets closest to the event are exactly the ones missing.